Personal details such as who the engineer is, what technologies they use and how they deploy can be stored once in JSON fields: `name`, `title`, `team`, `company`, `techStack`, `defaultBranch` and `deployProcess`. Sample values include `"main"` for the branch and `"canary"` for the deploy process. Skipping this step means being asked for the same details interactively. For the engineering plugin in Anthropic's `anthropics/knowledge-work-plugins` repository, the place to store them is a local file at `engineering/.claude/settings.local.json`.